A mobile developer is making a scheduling app whose screen fits ten patients at a time. Testing against two FHIR sandbox servers, he sees that they send back batches of different sizes for the same search, and he wants to ask for exactly ten.

The parameter he needs is `_count`. The pagination reference in the fhir-developer skill, which belongs to Anthropic's Claude for Healthcare plugin, describes `_count` as the number of results per page. Its default is server-defined, often 10-100, so a request that leaves it out gets whatever size each server has chosen. To set the page size himself, he adds it to the query string, as in the reference's example URL:

```
https://fhir.example.org/Patient?name=Smith&_count=10
```